# Timeline: How Syracuse University Adopted Claude

This sequence follows Anthropic's Claude Enterprise case study on Syracuse University, a private research university in New York with more than 20,000 students.

**More than a year of evaluation.** Syracuse assessed multiple AI providers before it chose Claude, and model quality accounted for only part of the decision. Jeff Rubin, Senior Vice President and Chief Digital Officer, said the ethical side, the safety and the values matched what the university wants to do within higher education. From the beginning, he said, Anthropic saw Syracuse "as a partner, not a standard vendor relationship." For Andrew Joncas, Assistant Vice President of Enterprise Data and AI, two signs of that alignment were Anthropic's open publication of the MCP standard and its readiness to share unflattering test results.

**October 2025.** Every student, faculty member and staff member received a Claude license under a university-wide digital transformation. Syracuse focused on training, governance and classroom integration, while the data and AI team began building custom applications on Claude's models, tied to institutional data, for advising, fundraising and operations.

**October through April.** Peak daily active users grew 394% among students and 214% among staff.

**A one-week turnaround (undated).** When Syracuse's team raised its need for enterprise-scale Claude Code quotas, Anthropic came back within a week with a beta program.

**At the time of the case study.** Weekly active usage stood at 80-90% of licensed users, and the majority of conversations included file uploads rather than text-only prompts. Of the 139 members of the university leadership team, 123 were actively using Claude.